An operations manager at a news and advertising agency is reviewing what a new connector can do before her teams use it. The newsroom wants pictures of real events, the ad team wants concept imagery, and both sometimes want moving footage. She asks whether search covers all four combinations.

It does. The Getty Images MCP server in the Claude marketplace lists four search tools, split by content type (creative or editorial) and by medium (images or videos):

```
search_for_creative_images_by_phrase
search_for_creative_videos_by_phrase
search_for_editorial_images_by_phrase
search_for_editorial_videos_by_phrase
```

The two editorial tools suit the newsroom, since the listing ties its editorial search to real-world moments. The two creative tools suit brand-driven work. Her teams will need an existing Getty Images Premium Access subscription or Editorial Subscription permission.